A marketing agency's developer wants a report of approved and blocked Claude requests broken down by where employees sent them from. His workaround guesses the origin from wording in the transcript.

The prompt frame in Inference hooks states the origin directly. Inference hooks are a Claude Enterprise feature in which Anthropic posts a JSON frame to your AI security server before inference starts and receives an allow or deny verdict. The frame's `source` object has two fields: `application` is the Claude product, and `client` is the kind of app. For example:

```json
{
  "source": {
    "application": "claude-ai",
    "client": "web"
  }
}
```

He can record both values next to each verdict and group the report by them. The HTTP `User-Agent` header is no substitute, since it is always `anthropic-dlp/1`.